Prompt caching on Claude Platform supports large document processing: complete long-form material, images included, can go into the prompt without increasing response latency. The feature stores a prompt prefix so later requests can resume from it. A developer can embed entire books, papers, documentation, or podcast transcripts in the prompt and let users ask questions about them, which makes a knowledge base interactive.